Suppose the plan behind last run's results is missing, and repeating the task looks like a way to see it again. In the Claude Managed Agents beta this does not work and should never be tried: whatever the repeat produces belongs to the repeat. Each run has its own dynamic workflow, so the earlier run's events and threads are the place to look when its workflow cannot be printed.